The tool runner (`BetaToolRunner`, in beta) is the default way to do tool use with Anthropic's Go SDK for the Claude API. It drives the exchange of tool calls and results so that the application doesn't have to. Three needs justify writing the loop by hand instead: a person has to approve a tool call before it executes, the code needs custom logging, or tools should run only under certain conditions. Async tools are a separate exception, because the runner doesn't support them.